**Reporting an explicit "No" to an MCP server**

Suppose a Model Context Protocol (MCP) server asks, through elicitation, for a user's contact information, and the user clicks "No" or "Reject". That click is a deliberate choice, unlike closing the dialog, and the client needs to report it as a refusal. The response typically has no `content` field. Under the 2026-07-28 MCP specification, the client expresses this explicit refusal by setting the response's `action` field to `"decline"`, as in `{"action": "decline"}`.